**The main branch has fallen behind**

Ingrid runs several parallel coding jobs in Claude Desktop, each in its own separate working copy of the repository. She had grown used to her main checkout staying current without any effort. One week she noticed that it was many commits behind her team's.

Those jobs are worktree sessions in Code. They used to update the local base branch, and the checkout's files with it, in the background. Claude Desktop v6.6395.0 (2026-11-17) stopped that, so worktree sessions leave the local base branch and the checkout's files as they are.

Updating the branch became Ingrid's own step. With the base branch checked out, she runs:

```bash
git pull
```

She adds the command to her morning routine, since starting another worktree session won't refresh that branch for her.